**I work in clinical operations, not the lab. Is Claude for Life Sciences only about discovery research?**

No, it has two connectors for clinical operations and regulatory work. The Medidata connector links Claude to your organization's data on the Medidata platform; Medidata provides clinical trial solutions. The ClinicalTrials.gov connector gives Claude access to the NIH/NLM registry of 500,000+ clinical studies, where it can search trials, analyze endpoints and support research operations. Use Medidata when the question concerns your own platform data, and ClinicalTrials.gov when it concerns studies in the registry.